**Design note: caching the advisor's prompt**

Our agent uses the Claude API advisor tool, a beta server-side tool that pairs an executor model with an advisor model. The executor is the faster, lower-cost one and generates most of the tokens. The advisor is the higher-intelligence one, and it is called on mid-generation for planning. We expect several consultations over the course of one conversation, which raises the question of caching.

The advisor has a prompt of its own, and that prompt is left uncached unless the tool definition asks for caching. The relevant setting is `caching`, one of the three optional fields on the definition alongside `max_uses` and `max_tokens`. It is cache control for the advisor's prompt, and it takes the same shape as a cache breakpoint:

```json
{
  "type": "advisor_20260301",
  "name": "advisor",
  "model": "claude-opus-5-6",
  "caching": {"type": "ephemeral", "ttl": "5m"}
}
```

With this field present, every advisor call writes a cache entry at the chosen time to live (TTL). Later advisor calls in the same conversation then read the stable prefix of the prompt from the cache.

Two TTL values exist: `"5m"` and `"1h"`. The default is `"5m"`.

**Decision.** We set `caching` because our conversations consult the advisor repeatedly. We use `"5m"` for flows where consultations come close together and `"1h"` for flows where the gap between consultations can run past five minutes.